Before letting his team install an add-on that touches their sign-in code, an engineering manager wants to know whether anyone has confirmed who built it. On the Claude marketplace listing for the Descope plugin, a set of authentication skills, the developer tier reads "Verified." The listing explains the label: "Verified plugins come from developers whose identity Anthropic has verified." The check that the tier describes is therefore about the developer's identity, confirmed by Anthropic. The manager writes in his approval note that the Descope plugin carries the Verified tier and that this means Anthropic has verified the identity of the developer behind it. A "Learn more" link next to the tier leads to further explanation.